There are two ways to let Prometheus keep reaching metrics port 9464, which a new network policy closes when self-hosted Claude Managed Agents on Kubernetes turns on its egress gateway, the `cma-egress` proxy. Which one applies depends on `egressGateway.ownAPIPortPolicy`. If that is `true`, admit the scraper on 9464 in a network policy that you maintain, and skip the chart value. Otherwise, open `cma-server-values.yaml` and give the namespace that Prometheus runs in to `server.telemetry.prometheus.scraper.namespace`.